Overnight, a bike-share operator's batch job has Claude sort rider comments by topic. Its developer wants to replace the job's ownerless secret with one that survives staff changes, and he is working out whom to involve.

The old secret is a legacy workspace key. For an unattended job that must use a key, the replacement is a service account key, which acts as a service account, and getting one involves an organization admin. The developer asks the admin to create the key.

If the job needs a new service account, the admin handles that too. The admin creates it on the Service accounts page of the Claude Console (`platform.claude.com/keys/service-accounts`) and adds it to the workspace. Once the key exists, the developer puts it where the job reads its key, disables the old one, confirms that requests succeed, and deletes the old key.